Searching the settings for a field that accepts a monitoring vendor's address, the developer of a podcast-transcript search tool comes up empty. She wants records of her app's Claude requests to reach the dashboard that her team already watches, and she assumed that Anthropic's servers would forward them.

With OpenTelemetry tracing, the path runs through her own code. The Anthropic SDK emits spans (records of individual requests and tool uses) inside her application. Her application's OpenTelemetry exporter, the component that ships spans elsewhere, then sends them to the observability platform. The destination is therefore set on the exporter. She registers a tracer provider, the OpenTelemetry object that creates spans and passes them to the exporter, before the first call that she wants traced. She then uses an OTLP exporter that points to her platform. Her Anthropic SDK calls stay the same.